**Telling a startup script which agent is running**

Amara launches Claude Code with different agents depending on the job: one for reviewing code and one for writing database migrations. A script runs each time a session begins, and she wants it to do different setup for each. So far she has passed a home-made variable on the command line to signal which one she chose.

Her script is a SessionStart hook, which Claude Code runs at the start of a session and supplies with input data. Claude Code 2.1.2 (January 9, 2026) added `agent_type` to that SessionStart hook input. The field is populated if `--agent` is specified.

Amara can drop her variable and have the script read `agent_type` from its input. The condition matters: she should write the script to handle sessions launched without `--agent` too, because it can only count on a value when that flag was given.